**Counting 28-pixel squares: how Claude measures an image**

Lay a grid of 28-by-28-pixel squares over an image sent to the Claude API. Each square the image touches, even partly, costs one visual token, so the total is `ceil(width / 28) * ceil(height / 28)`. A 1920x1080 screenshot spans 69 columns and 39 rows, or 2691 visual tokens.

Each model has two ceilings. Claude 4.7 and later models form the high-resolution tier, with a 2576 px long edge and 4784 visual tokens. Every other model is in the standard tier, with 1568 px and 1568 tokens. In Python, the test against both ceilings reads:

```python
import math

def fits(w, h, max_edge, max_tokens):
    return (math.ceil(w / 28) * 28 <= max_edge and math.ceil(h / 28) * 28 <= max_edge
            and math.ceil(w / 28) * math.ceil(h / 28) <= max_tokens)
```

The edge comparison uses each side rounded up to a multiple of 28. A sizing helper built on this test hands back the original dimensions when they pass, and always reports the size before padding.

An image that fails is shrunk to the largest aspect-preserving size that passes, and for most photos and screenshots the token clause is the one that binds. On the standard tier, 1568x882 respects the edge limit but covers 56 by 32 squares, 1792 tokens, so the screenshot above becomes 1456x819 (52 by 30, 1560 tokens). The high-resolution tier leaves it at 1920x1080. Coordinate math done with the other tier's limits shifts every result and raises no error.

Claude fills out partial squares by padding every image to a multiple of 28 along the bottom and right, so 1456x819 gains 21 rows below. Bounding boxes, click points and UI element positions are measured from the top-left corner of the resized image, which that padding does not move.